**Q: When I start Claude Code in screen reader mode, my reader speaks fairly slowly and gets cut off partway through the startup message. Can the interface wait longer before it appears?**

It can. In screen reader mode, Claude Code holds the first interface render after the startup confirmation line, so your screen reader can speak that line in full before new output interrupts it. The environment variable `CLAUDE_AX_STARTUP_QUIET_MS` sets the hold in milliseconds, with a default of `3000`.

```bash
export CLAUDE_AX_STARTUP_QUIET_MS=8000
claude
```

Use `0` to render immediately. The cap is `600000`, or 10 minutes, and your first keystroke ends the hold early. Project and local settings are ignored for this variable, and it requires Claude Code v2.1.217 or later.